**What comes bundled with the Synthflow plugin?**

Besides the connection to Synthflow's hosted MCP server, the Synthflow plugin for Claude ships two skills and one extra connector. The first skill, call-review, audits a voice agent's recent calls for problems. The second, prompt-review, checks a voice-agent prompt before it is deployed. The docs-search connector lets Claude look up information about Synthflow setup and features. Synthflow itself is an AI voice-agent platform, and the plugin is listed in the Claude plugin marketplace for use with Claude Code.